**`claude plugin init` and `.claude/skills` plugins**

`claude plugin init` is a command added in Claude Code 2.1.157 that scaffolds a new plugin in `.claude/skills`:

```bash
claude plugin init <name>
```

From that release, plugins in `.claude/skills` directories were loaded automatically, with no marketplace required. The version also added autocomplete for arguments to the `/plugin` command, covering subcommands, installed plugin names and plugins from known marketplaces.